**Q: Claude Code told me "We're changing auto mode to no longer charge for classifier requests in Claude Code. However, this session isn't eligible." Does that mean auto mode got shut off for me?**

No, auto mode keeps working. Auto mode uses a classifier to check actions like shell commands and network requests before they run, and where server-side checks are on, the server handles most of that checking. The notice means the server's checks aren't reaching your session, so Claude Code is sending its own classifier requests instead.

The practical effect is on billing: those requests count toward your token usage as they did before. The exception is when the API has stopped accepting them, in which case most actions auto mode would check need your approval or are denied.